# The HTTP layer of the Anthropic Python SDK v1

Earlier `0.x` releases of the Anthropic Python SDK sent their requests through the `httpx` library. That library is no longer actively maintained, so version 1 of the SDK is built on `httpx2` instead. The Pydantic team maintains `httpx2` as an API-compatible fork. It continues `httpx` as a drop-in replacement, with the same classes and the same behaviour, and it includes security fixes.

How much the switch matters depends on how a program touches the HTTP layer. Three cases exist.

**Plain values.** A program that only passes values such as `timeout=30.0` or `max_retries=3` likely has nothing to change.

**Objects that cross the boundary.** Code is affected when it hands `httpx` objects to the SDK or inspects the ones that come back. On the returning side, these are now `httpx2` types: `APIStatusError.response`, `APIConnectionError.request`, the `response.http_response`, `.headers` and `.url` of raw responses, and the `response=` argument given to event hooks on a custom `http_client`. Their attributes are exactly what they were, so reading `status_code` or a header works as before. Only `isinstance` checks and type annotations that name `httpx.Response`, `httpx.Request` or `httpx.Headers` have to name the `httpx2` class instead.

**Tooling that hooks `httpx` itself.** Tracing or APM (application performance monitoring) instrumentation and HTTP mocking libraries are the exception to the plain-values case. They continue to run after the upgrade, but they silently stop seeing the SDK's requests until they are pointed at `httpx2`.